The **Client ID**, **Client secret** and **Token URL** fields in Claude Tag's Salesforce connect form carry the OAuth 2.0 client credentials. **Client ID** takes the Consumer Key of the Salesforce connected app, and **Client secret** takes that app's Consumer Secret. **Token URL** takes the token endpoint of the Salesforce org, which has this shape, with the org's own My Domain host at the front:

```text
https://yourcompany.my.salesforce.com/services/oauth2/token
```